**User, assistant, user: the role pattern of a Claude tool result request**

Request, call and outcome are the three things that Ring 1 (the one-tool, one-turn stage of the Claude Platform tutorial "Build a tool-using agent") sends after running its calendar tool. The user's scheduling text is repeated unchanged in first place. The second and third places are filled by these two Python dicts, built from the first `response`, the `tool_use` block within it and the tool's `result`:

```python
{"role": "assistant", "content": response.content}

{
    "role": "user",
    "content": [
        {
            "type": "tool_result",
            "tool_use_id": tool_use.id,
            "content": json.dumps(result),
        }
    ],
}
```

Together the three entries form the `messages` array of the follow-up `client.messages.create` call.